Priyanka maintains a tutoring app built with React Native, and its embedded Zoom meetings have started misbehaving in different ways on different phones. She wants one short checklist before she digs through logs.

The Zoom plugin in Anthropic's knowledge-work-plugins GitHub repository, at `partner-built/zoom-plugin`, includes one. The plugin is a Claude plugin for planning, building and debugging Zoom integrations, and it carries a React Native troubleshooting guide for the Zoom Meeting SDK at this path:

```
partner-built/zoom-plugin/skills/meeting-sdk/react-native/troubleshooting/common-issues.md
```

The guide, titled Common Issues, covers five areas: `joinMeeting` failing immediately, `startMeeting` failing, provider/hook misuse, iOS-specific initialization issues, and an Android language crash risk. Priyanka can match each bug report to one of those five headings and run the checks listed under it.